Dmitri's nightly job configures Claude in forty Slack channels, and last night it crashed halfway. He doesn't know which channels it finished, and he worries that a rerun will create duplicates.

With the Claude Tag API (in beta, for Claude Enterprise organizations), he can simply run the job again. The setup request, `POST https://api.anthropic.com/v1/organizations/claude_tag/slack_channels`, is safe to repeat. When a channel is already set up, the request applies the settings that it carries and returns the same channel.

Each response holds the channel's `id`, a value starting with `slch_`. It is separate from the channel ID that Slack uses, such as `C05HJKL6MNP`. Dmitri should store the `slch_` value, for example as `CHANNEL_ID`, because later requests that read or change the channel put it in the path: `/v1/organizations/claude_tag/slack_channels/$CHANNEL_ID`.